**Do I still have to loop over a Skill's versions and remove them one at a time before deleting the Skill?**

Only if your requests still send the `skills-2025-10-02` beta header, under which the Claude Skills API returns a 400 error while any version exists. Without the header, one call removes the Skill and all of its versions:

```
DELETE /v1/skills/{skill_id}
```

After you migrate, the same applies to SDK deletes through `client.skills` and through `client.beta.skills`. The loop becomes unnecessary, but a protection also goes away: the API no longer refuses to delete a Skill that has versions. If any of your code treated that 400 error as a guard against removing a Skill in use, add your own check before the delete call.